**Q: A developer sent me an error ending in "If other sessions work and this one keeps failing, start a new session". I run the gateway. What happened?**

Your LLM gateway returned a `400` or `422` whose body Claude Code didn't recognize, on a request carrying `thinking` or `redacted_thinking` blocks from earlier turns. Claude Code retried with the same body, then without those blocks, and the gateway rejected both.

Another retry of the same request can follow, such as the retry without tool search. When none does, the developer sees the original error followed by that sentence, and later requests carry the thinking blocks again. If your gateway rewrites the upstream provider's error bodies, forward them unmodified so Claude Code can recognize the error. Otherwise, no gateway change is needed.